Two analysts at an online tutoring company disagree about their shared list of items from Anthropic. Mei wants them arranged by the day each one arrived. Olu cares about which ones moved recently, even if they arrived weeks ago.

Both orders exist in the Claude platform's beta Compliance API. The type `BetaComplianceReviewCaseOrderBy` names the field that a list of review cases is sorted by, and it has two values:

- `"created_at"` sorts by when Anthropic sent the case.
- `"updated_at"` sorts by when the case last changed.

Mei's view uses `"created_at"`, since arrival means the moment Anthropic sent the case. Olu's uses `"updated_at"`, which follows the latest change instead. The list itself comes from `GET /v1/compliance/review/cases`, which is newest first by default.